Marco's release job uses Claude Code with `CLAUDE_CODE_RETRY_WATCHDOG=1`, which keeps retrying `429` and `529` capacity errors in unattended sessions. One night a request sat waiting for hours and held up a shared runner that other teams needed. He wants patience, but with a ceiling.

By default that wait has no limit. `CLAUDE_CODE_RETRY_WATCHDOG_MAX_WAIT_MS`, in Claude Code v2.1.295 or later, sets the maximum time in milliseconds that each API request spends waiting out those errors. After the time is spent, the next `429` or `529` capacity error ends the request.

```bash
export CLAUDE_CODE_RETRY_WATCHDOG=1
export CLAUDE_CODE_RETRY_WATCHDOG_MAX_WAIT_MS=1800000
```

Here `1800000` means 30 minutes. The value must be a positive whole number in plain digits, and the cap counts per API request. It applies when `CLAUDE_CODE_RETRY_WATCHDOG` is set.